**Why Claude is calling tools one at a time**

A Claude API application may see Claude work through tools one after another in a situation better served by parallel calls. The first place to look is the conversation history the application sends back, because its formatting is the probable reason. Returning each tool's output in its own separate turn is the pattern to avoid. Collect the outputs instead and send them together in a single user message that holds all of the `tool_result` blocks.